**Detecting a mid-run model swap in a subagent**

To learn whether a Claude Code subagent changed models while it ran, a Python Agent SDK application can look for an ordered list of models in the `Agent` tool result. That list exists only when a swap took place, and back-to-back uses of the same model show up once. Its key is `modelsUsed`, available from Claude Code v2.1.212 on results whose `status` is `"completed"` or `"async_launched"`. For an `async_launched` result, it covers the models used before backgrounding.

```python
"modelsUsed": list[str] | None  # set only after a mid-run swap
```